Before approving an upgrade, the finance lead at a board-game publisher wants the rulebook-answering bot's bill compared line by line. In a typical month the bot uses 5 million input tokens, 2 million output tokens and 20 million prompt cache reads on Claude Fable 5.

Claude Fable 5.2 is cheaper on each of those three prices, in USD per million tokens:

| | Claude Fable 5 | Claude Fable 5.2 |
|---|---|---|
| Input | $10 | $8 |
| Output | $50 | $40 |
| Prompt cache reads | $1 | $0.20 |

At identical volumes, those three lines total $170 on `claude-fable-5` ($50 + $100 + $20) and $124 on `claude-fable-5-2` ($40 + $80 + $4). Cache-read prices differ by model, so the $0.20 figure shouldn't be reused for other models. The developer should still measure real cost again after switching.